**Managing Claude Tag in Slack alongside other Terraform resources**

Adding Claude Tag in Slack to an existing Terraform configuration brings in a second identity, an Enterprise Admin API key for a Claude Enterprise organization. If that key sits in `ANTHROPIC_API_KEY`, neighboring Anthropic provider blocks can end up using it. Setting `profile` in each of those blocks prevents this, since a block's `profile` outranks the environment variable. The Claude Tag side gets its own provider block or configuration, pinned to the Enterprise organization. The beta resource types involved match the pattern `anthropic_beta_claude_tag_*`.